A request to approve an agentic AI use case does not have to be handled as a single "AI yes or no" choice. The alternative that Anthropic teaches is to split it into pieces a security leader can reason about: the specific actions, the scopes and the blast radii. That mental model is one of the listed learning topics of Anthropic's on-demand webinar "Secure the Advantage: A CISO's Guide to Agentic AI".